`query()` and `ClaudeSDKClient.receive_response()` in the Python Claude Agent SDK have the same return type: an `AsyncIterator[Message]` that terminates after a `ResultMessage`. A single helper written around `async for msg in stream` can therefore consume the output of either one. The April 2026 Claude Cookbook vulnerability detection notebook does this with a function called `collect`, shown here reduced to the loop and its error check:

```python
async def collect(stream: AsyncIterator[Message]) -> str:
    final = ""
    async for msg in stream:
        if isinstance(msg, ResultMessage) and msg.is_error:
            raise RuntimeError(msg.result)
    return final
```